Work that once took between 3 hours and 2 days came down to minutes, according to a partner attorney with 15 years of experience who is quoted in Anthropic's case study on Law&Company. A solo practitioner in the same case study reached for a software comparison: "it's like how a single developer using Claude can be as effective as a team of 10 junior developers." That lawyer credited the modularization of case handling. Both were describing SuperLawyer, the South Korean company's AI legal assistant.